**Flashcards: identifying Claude Haiku 5.5**

**Front:** When was Claude Haiku 5.5 released, and for what work?
**Back:** It was released on October 7, 2026, for jobs that arrive in high volume and need quick answers: classification, extraction, routing, and subagent tasks.

**Front:** Can it read a photographed receipt? Can it draw one?
**Back:** Claude Haiku 5.5 accepts images as well as text, so it can read the photo. Its responses are text only.

**Front:** Does the October release date mean that its knowledge runs to October?
**Back:** No. The training data cutoff of Claude Haiku 5.5 is June 2026, and so is its reliable knowledge cutoff, meaning the date through which its knowledge is most extensive and reliable. Claude Fable 5.2 has the same reliable cutoff. Claude Opus 5.6 and Claude Sonnet 5.6 extend to October 2026.

**Front:** A request goes to Amazon Bedrock. Which model ID?
**Back:** Use `anthropic.claude-haiku-5-5`. On Amazon Bedrock (bedrock-runtime), the ID becomes `global.anthropic.claude-haiku-5-5`.

**Front:** Claude Platform on AWS also runs on AWS. Does it take the Bedrock-style ID?
**Back:** It takes plain `claude-haiku-5-5`, as do the Claude API, Microsoft Foundry, and Claude Models on Google Cloud, whether Google managed or Anthropic managed.

**Front:** Where is a Claude Haiku 5.5 thinking block usable?
**Back:** It works in the account that produced it and in accounts linked to that account, and nowhere else.